**`retrieve`, `update` and `archive` on `federation.issuers` (Anthropic TypeScript SDK, beta)**

The `retrieve`, `update` and `archive` methods of `client.beta.organization.federation.issuers` each act on one federation issuer, identified by `federationIssuerID` as the first argument and followed by a parameters object. `retrieve` sends GET /v1/organizations/federation_issuers/{federation_issuer_id}, `update` sends POST to that path, and `archive` sends POST to /v1/organizations/federation_issuers/{federation_issuer_id}/archive. Every one of these beta methods returns a `BetaFederationIssuer`.

```ts
client.beta.organization.federation.issuers.retrieve(federationIssuerID, { ...params });
client.beta.organization.federation.issuers.update(federationIssuerID, { ...params });
client.beta.organization.federation.issuers.archive(federationIssuerID, { ...params });
```